Checking `XDG_CONFIG_HOME` answers one question for users of the Anthropic Ruby SDK: are the `ant` CLI and the `anthropic` gem reading the same folder? It becomes relevant after an `ant auth login` sign-in has been renewed, for example with `ant models list`, and Claude API calls from Ruby still come back with 401. The two programs may be looking at different config folders.